The volunteer secretary of a rowing club inherited the club crest as an SVG file from a former member. He needs it as a PNG at a particular size for the newsletter, and he also wants a new icon for the junior squad, which nobody has drawn yet. The committee may want changes to both next season.

The SVG Logo & Icon Maker plugin for Claude handles both starting points. Claude can take an SVG that the user already has, such as the crest, or draw the graphic as SVG itself, as the junior icon requires. It then exports the graphic at the size the user needs; the plugin's formats are PNG, PDF and EPS. Claude also gives the user the SVG code so the graphic can be changed later, which leaves the secretary something to edit when the committee asks.